The morning after a key rollout, a developer on a fitness-class scheduling assistant finds a second change that nobody requested: Access Transparency is now on. The only thing her colleague did was connect the company's own encryption key to their Claude Platform setup.

The two events can be linked. Her colleague attached a key through customer-managed encryption keys (CMEK), which has Anthropic encrypt certain data at rest using a key held in the customer's AWS KMS, Google Cloud KMS, or Azure Key Vault. Attaching such a key can also turn on Access Transparency. The reach of that effect is either one workspace or the entire organization, so teams in other workspaces may be affected as well. She checks which scope applies and adds this possible side effect to the team's key-setup notes.